**Q: Is the streaming idle timeout in Claude Code fixed at 90 seconds?**

No. Ninety seconds is only the default, and you can change it. Claude Code 2.1.84 added an environment variable that configures the threshold of the streaming idle watchdog:

```
CLAUDE_STREAM_IDLE_TIMEOUT_MS
```

If you leave the variable unset, the watchdog keeps its default of 90 seconds. Set it when you want a different idle threshold for streaming in Claude Code 2.1.84 or later.